**What's logged when Claude in Chrome or the built-in browser checks whether a site is safe? Is the site name kept?**

In an Enterprise Admin Console deployment, Anthropic stores logs of site safety check requests from Claude in Chrome and the built-in browser. The logs contain the user's account ID, IP address, the timestamp of the request, and the user's OS/Chrome version.

When the checked site is on Anthropic's site safety list, Anthropic also keeps a separate record that includes the site's host name. That second record carries no account ID, organization ID, or IP address.